**How to set up and maintain the `privacy-legal` practice profile**

These steps cover the first run of the `privacy-legal` plugin from Anthropic's Claude for Legal repository and the upkeep of its practice profile, the file that records a team's positions and house style.

1. **Gather three seed documents.** Have ready your public privacy policy URL, your standard data processing agreement (DPA), and one privacy impact assessment (PIA) that you are happy with.

2. **Start the interview.**

```
/privacy-legal:cold-start-interview
```

3. **Answer the questions.** You will be asked whether you are a controller or a processor, which regulations actually apply, and what you will and won't agree to in a DPA. The plugin then reads the seed documents to learn your real positions and house style.

4. **Find the result.** The `cold-start-interview` skill writes a CLAUDE.md from your answers and the seed documents. The file survives plugin updates and is stored here:

```
~/.claude/plugins/config/claude-for-legal/privacy-legal/CLAUDE.md
```

5. **Use a command that relies on it.** `/privacy-legal:dsar-response`, which handles data subject access requests (DSARs), takes its systems list from this config file. It walks you through five stages in order: classify, verify, locate, exemptions, draft.

6. **Keep the profile current.** The profile improves with use. Skills tell you when an output relied on a default that you should tune, and the `policy-monitor` skill proposes updates when policy and practice drift apart. To make a change, re-run setup, edit the CLAUDE.md file directly, or tell a skill to record a new position.